The bot type is the Zoom Team Chat integration that runs on the Chatbot API, according to the Team Chat get-started guide of the Zoom plugin in Anthropic's knowledge-work-plugins repository. It authenticates with `client_credentials` and uses the `/v2/im/chat/messages` endpoint family. Whatever it posts appears as sent by the bot. The guide lists it as the alternative to the user type, which relies on the Team Chat API instead.